**Odd gap: our OpenTelemetry destination for the Claude API is delivering, yet certain requests never produce a server-side span. What could be dropping them on purpose?**

Look at the sampled flag in the `traceparent` header of those requests. `traceparent` is the W3C header that carries trace context, and the Claude API obeys its sampled flag: when the flag is off, the API skips the request's span and every span that would sit beneath it. If your application calls Claude through the Anthropic SDK, the flag isn't a separate setting. The SDK writes the header with your application's propagator, and the flag follows your application's OpenTelemetry sampler. A trace that your sampler leaves out therefore has no Claude API spans either.